The Claude Code security-guidance plugin lists a git repository for your working directory as a prerequisite. Two of its three layers depend on it: the end-of-turn review and the commit review both diff against git state. Outside a repository, those two reviews skip silently, without any message. The third layer, the per-edit pattern check that scans file content Claude writes for risky calls, does not use git and works anywhere.